**Can an MCP server ship its own skills now, or is it still only tools?**

It can ship skills too, in beta. Anthropic's Claude changelog announced the feature, called Skills over MCP, on November 24, 2026, under the title "MCP servers now deliver skills". An MCP server can bring its own skills and deliver them alongside its tools. The feature is on by default on Pro, Max, and Ultra plans, while Team and Enterprise members who sign in with /login need an admin to turn it on first.